**The engineer's handoff list for a tunnel connector**

The connector handoff is the set of details that passes from the engineer to an Owner (Owner or Primary Owner) before an MCP server on a Claude Enterprise MCP tunnel is added in claude.ai. It has three items. First is the connector URL, for example `https://docs.abc123.tunnel.anthropic.com/mcp`. Second is a statement of which authentication settings to pick. Third is the OAuth client ID, which is included only when there is one.